**Four statuses stop the client; everything else waits one second**

Reconnecting is the default response to trouble while a Python client follows a Claude Managed Agents turn with async tools on. The server can end a stream with no error after several minutes without an event, and connections drop, so the reference client pauses for a second and opens a fresh stream. HTTP 400, 401, 403 and 404 are the exceptions: they are treated as fatal and propagate to the caller. The test is made on the `status_code` of `anthropic.APIError`.

```python
while True:
    try:
        with client.beta.sessions.events.stream(session.id) as stream:
            ...  # return when the turn is over
    except anthropic.APIError as error:
        if getattr(error, "status_code", None) in (400, 401, 403, 404):
            raise
    time.sleep(1)
```